**Removals are free, aren't they? I thought only the tags I set count against the per-request cap for Claude project tags.**

Removals do count. One Admin API request to set a project's tags can include up to 64 tag keys, and keys whose values you remove are part of that total. A request that sets 10 keys and removes 5 uses 15 of the 64.

A separate limit shares the same number: an organization can have 64 active tag keys. One cap applies to each request and the other to the organization, so check which one you are reading about. Project tags in the Admin API are in beta under the header `ce-project-tags-2026-10-09`.